Background compaction on Claude Platform (beta) begins with two actions: the application sends the compaction request, which asks for a summary, with the history as it currently stands, and it records how many messages that request held. The count matters because the history grows between sending the request and using its result. When the summary is swapped in for the old messages, the recorded number marks where the summarized part ends, so the newer turns stay in place.